**Q: If I delete a domain entry from a Claude Tag Bundle, does that host automatically become blocked?**

Not automatically. A Bundle Domain is an entry that allows or blocks requests in the sessions that can use a Claude Tag Bundle. Once you delete it, the requests that it allowed or blocked are decided by whatever else covers them. The deletion removes that entry's decision rather than reversing it, and this applies equally to an entry that allowed requests and to one that blocked them. The endpoint is Delete Bundle Domain in Anthropic's beta Organization API:

```http
DELETE /v1/organizations/claude_tag/bundles/{bundle_id}/domains/{domain_id}
```